On Monday morning, a garden-design service tries to finish a planting plan that `claude-haiku-5-5` left incomplete long before. The saved continuation key is rejected, and another plan never came with a key at all.

That key is a resumption token from Resumable Messages, a beta on Claude Platform (header `resumption-2026-10-08`). Tokens have limits on lifetime and size, and some stops return none. An expired token produces a 400 error with the code `resumption_token_unusable`.

With no usable token, the service has three options:

- **Retry** an earlier resuming request with its token and blocks, discarding later responses. This works only until that token expires, and server tools can run again.
- **Start again** without a token or the turn's blocks, clearing the turn's output from the display.
- **Ask Claude to continue** with a `user` message after the complete blocks, once the turn is prepared.

If the context window is full, shorten the conversation and start again.